**`claude plugin details` and the Installed tab: where plugin metadata comes from**

`claude plugin details` and the Installed tab both show display metadata for Claude Code plugins. Version 2.1.265 (September 8, 2026) changed the order in which that metadata is drawn. The plugin's marketplace entry became the preferred origin, ahead of `plugin.json`. The `plugin.json` file still contributes, because it fills any gaps that the marketplace entry leaves.